**Update Slack Channel (Claude Tag, beta Organization API)**

Update Slack Channel changes the Claude Tag settings that a Slack channel stores. It belongs to Anthropic's beta Organization API.

```
POST /v1/organizations/claude_tag/slack_channels/{id}
```

The update is partial. A setting left out of the request is unchanged, and a setting sent as null is cleared, so the channel inherits it. If any value is refused, no setting in the request is stored. A group direct message takes no settings, and the request returns 400 for one.